**When Claude says it can't use a custom connector's credential**

One cause of this report in Claude Tag is that no allow rule is sending the credential. To check, an admin goes to the **Claude's connectors** tab, finds the connector in the **Custom hosts** group, opens it, and reads the **Access from** table. A credential lacking an allow rule shows as **Not enabled** there, and the admin resolves it with **Enable** followed by a confirmation.